**Is the app at risk when transcript delivery stops?**

A dashboard for a car-dealership lead assistant shows zero new conversation copies and zero new safety records since morning, and the product manager wants to know whether customer chats are about to fail too. The cause is a broken bucket, the one that Enterprise Frontier Safeguards (EFS, in beta) uses for Transcripts (readable prompts and responses) and Safety Correspondence (Safety Cases, Safety Notices, and your Safety Case Responses).

As long as Anthropic can't write there, no Transcripts or Safety Cases arrive in it. On Claude Platform and Claude Platform on AWS, this storage failing alone doesn't block requests, so the chats continue.

The word "alone" matters. If the same bucket also holds Sealed Safety Data, the encrypted data for automated monitoring, Anthropic might refuse requests after a grace period of up to 24 hours. Check which settings use the bucket, then restore write access.